**Q: What's the collapsible tool list after each turn in the Chat SDK × Managed Agents quickstart, and how does it survive a reload?**

That is the tool-call trace. The bridge to Managed Agents collects each `agent.tool_use` (name plus input hint, with failures marked from `agent.tool_result`) and posts the list as a fenced ```` ```tools ```` message when the turn ends cleanly; see `toolsFence` in `src/brief.ts`. It is never stored. `/api/history` re-derives it from the session's event log, so reloads keep it.

The page renders it collapsed and as plain text only, because tool inputs can quote text from pages the agent read. When porting, note that the trace is a plain text post: non-web adapters show the raw fence unless you filter it out or re-render it per surface.